Before approving a new plugin for her strategy team, an operations lead wants a count of what it brings into Claude and a rough idea of the ground it covers.

The Similarweb plugin's listing in the Claude marketplace shows 22 tools, and every tool name begins with the prefix "get-". The next part of the name shows the subject, which is websites, pages, segments, or apps. Eighteen of the names fall under websites or apps: sixteen start with get-websites- or get-website-, such as get-websites-traffic-sources, and two start with get-app-, such as get-app-app-store-rank. The other four are split evenly, with two get-pages- tools, including get-pages-popular-pages-agg, and two get-segments- tools, including get-segments-traffic-sources. She can read the full list under "Tools" on the Similarweb listing.